**Clinical Trial Forecast: inline citation forms**

Clinical Trial Forecast, a skill in Anthropic's anthropics/life-sciences repository, requires every fact to be cited inline. Four bracketed forms are accepted:

```
[NCT01234567]
[PMID 12345678]
[DOI 10.xxxx/yyyy]
[URL https://...]
```

In order, these are a trial's NCT id, a PubMed id, a DOI and a web address. Facts taken from the registry cite the NCT id.